Suppose an operator stops a misbehaving agent on a self-hosted Claude Managed Agents server, unpauses it later, and finds that one session's files are gone. A possible cause is that the session had no `/workspace` volume. Pausing ends the sandbox of each of the agent's sessions, even an idle one, and files kept only in that sandbox go with it. Nothing restores them on unpause. The thing to check for each session before pausing is therefore whether a `/workspace` volume exists.